**`has_more` in a List Users response (Claude API)**

`has_more` is a boolean field in the response of List Users, the Claude API endpoint `GET /v1/organizations/users` that lists an organization's members page by page. It indicates whether more results exist in the requested page direction. Direction comes from the cursor in the request: `after_id` asks for the page after a given object, and `before_id` asks for the page before one.